**Planning to store the last `zoom` region in my desktop driver so I can offset the following click. Is that state needed?**

Leave it out. With the beta computer toolset in the Anthropic Python and TypeScript SDKs (`BetaAbstractComputerToolset20260801`), returning a `zoom` image doesn't change the coordinate system. The points Claude sends afterward are still pixel positions in the full screenshot, not in the zoomed image.

Say your driver returns 1280x720 screenshots of a 2560x1440 display and has just answered a `zoom` call. If the next `left_click` has the `coordinate` `[640, 360]`, that is the middle of the full screenshot, and it maps to `(1280, 720)` on the display with your usual conversion. Adding a zoom offset would put the click in the wrong place.